Wanting to know how much of a helper agent's output went to reasoning, a data scientist inspects the token statistics of a finished task. The breakdown appears on her laptop but never on an older server.

In the Claude Agent SDK for Python, the `"completed"` output of the built-in `Agent` tool has a `usage` dictionary. When present, `thinking_tokens` under `output_tokens_details` is the number of output tokens in the subagent's final API request that were thinking tokens. It does not cover the whole run. The `output_tokens_details` key requires Python Agent SDK v0.2.136 or later, which bundles Claude Code v2.1.228. Another `usage` key, `fallback_credit`, requires Python Agent SDK v0.2.162 or later, which bundles Claude Code v2.1.285. She should check the server's SDK version and read the key defensively.

```python
details = result["usage"].get("output_tokens_details") or {}
print(details.get("thinking_tokens"))
```